**Q: Is there a ready-made prompt somewhere for getting Claude Code to write up a productivity report on my team, pulling from our Linear board?**

Yes. The GitHub repository anthropics/claude-code-monitoring-guide, titled the Claude Code ROI Measurement Guide, includes a file named `report-generation-prompt.md`. It holds a prompt meant for use with Claude Code's Linear MCP integration, the connection that lets Claude Code work with data from Linear, and its purpose is to generate comprehensive productivity reports. The wider repository is a walkthrough for setting up telemetry, measuring costs, tracking productivity and calculating return on investment (ROI) for Claude Code usage. Its README lists automated reporting through Linear as one of the things it covers.